Claude Platform on AWS exposes an API surface that matches the first-party Claude API, meaning the API that Anthropic offers directly. The match has same-day parity, so the two surfaces do not follow separate release schedules. The reason is that Anthropic operates the service. Some per-feature exceptions exist, so a developer who depends on one particular feature should check its availability on this platform.